**Spot the bug: a weather assistant on Claude Opus 5.6 (Anthropic Python SDK)**

This snippet calls the Claude API twice with adaptive thinking, the mode in which Claude decides whether to think. `client` is `anthropic.Anthropic()`, and `weather_tool` defines a tool named `get_weather`.

```python
question = {"role": "user", "content": "What's the weather in Paris?"}

response = client.messages.create(
    model="claude-opus-5-6",
    max_tokens=16000,
    thinking={"type": "adaptive", "display": "summarized"},
    tools=[weather_tool],
    messages=[question],
)

calls = [b for b in response.content if b.type == "tool_use"]
tool_results = [
    {"type": "tool_result", "tool_use_id": b.id,
     "content": "Current temperature: 72°F"}
    for b in calls
]

continuation = client.messages.create(
    model="claude-opus-5-6",
    max_tokens=16000,
    thinking={"type": "adaptive", "display": "summarized"},
    tools=[weather_tool],
    messages=[
        question,
        {"role": "assistant", "content": calls},
        {"role": "user", "content": tool_results},
    ],
)
```

**The bug.** The assistant message holds only `calls`. Claude Opus 5.6 might think before it requests `get_weather`, so the first response can include `thinking` blocks next to the `tool_use` block, and the filter throws them away. During tool use, the last assistant message's `thinking` blocks must go back to the API.

**The fix.** Send `{"role": "assistant", "content": response.content}` with nothing removed or edited.

**What was already right.** Each `tool_use` block gets one `tool_result`, matched through `tool_use_id`. The messages run question, assistant content, tool results. Both calls carry identical `model`, `max_tokens`, `thinking` and `tools` arguments.

**Reading the result.** A response may mix three block types, so branch on the type:

```python
for block in continuation.content:
    match block.type:
        case "thinking":
            print(block.thinking)
        case "tool_use":
            print(block.name, block.input)
        case "text":
            print(block.text)
```

The final weather answer is in the `text` blocks.